Four developers at a startup want a second pair of eyes on every change, but they would accept one person when an automated review finds the change sound. They don't want to design rules from nothing.

The Claude Approvals starter policy does this. Once enforced, it requires two people for a change, or one person when Claude's review passes:

```yaml
# .claude/approvals.yml
version: 1
mode: observe
rules:
  - purpose: "A change takes two people. When Claude's review passes, one is enough and Claude approves."
    paths: ["**"]
    verdict: { claude: comments, seats: 2 }
    override:
      - { if: "claude/code_review = pass", verdict: { claude: approves, seats: 1 } }
  - purpose: "A change in a .claude folder takes two people."
    paths: ["**/.claude/**"]
    nested: inherit
    verdict: { claude: comments, seats: 2 }
```

As written, the policy only observes: the **Claude Approvals** check shows what the rules would decide. The team deletes `mode: observe` to enforce it. Changes under a `.claude/` directory then still take two people, even with a passing review.